**Q: We're folding our subagents into the main agent with Anthropic's single-agent-loop-kit. When I add a new tool, is there anywhere to note which old pieces it makes redundant?**

There is a field for that. The last one in the kit's tool spec template, `skill/templates/tool_spec.md`, reads:

```markdown
**Replaces:** which subagent tools or prompt rules this makes unnecessary.
```

It covers two kinds of thing: tools that belonged to subagents, and rules written in prompts. The field fits the kit's Fold step, in which each remaining subagent is turned into a skill and tools in the main agent, one at a time, and compared. The kit scores every change on the same eval before and after, and a subagent only goes away when the numbers say its replacement holds.